**Q: What happens if I never mention my state when differentiating a lesson in Claude for Teachers?**

That depends on the subject. For math, ELA and science, the `k12-lesson-differentiation` skill proceeds with national defaults: CCSS for math and ELA, NGSS for science. It also adds a single footer line to the teacher plan:

*"Standards applied using [CCSS / NGSS] — if you're in Texas, Virginia, Oklahoma, or another state with a distinct framework, share your state and I'll re-anchor."*

Social studies is handled differently. For that subject, the skill tells Claude to ask which state you teach in before proceeding. These fallbacks apply only when no state signal appears in the conversation or the uploaded lesson.